**Worked example: tuning a slow Claude API app from Claude Code**

Priya maintains a support tool built on the Claude API, and its users complain about waiting. She runs Claude Code 2.1.321 behind her company's Claude apps gateway, where she has no spend limit. She also has an eval, a set of test cases for judging the tool's answers.

She begins in `/model` because she wants an older model for this session. Version 2.1.321 (November 9, 2026) made "More models" an unnumbered row beneath all the others. When she opens it, the older models appear under it and the other rows keep their numbers.

Next she runs a command that version 2.1.319 (November 6, 2026) introduced:

```
/claude-api latency-optimize
```

It looks for the places where her Claude API code makes people wait, and it tries faster settings against her eval.

Earlier in the session, a subagent had summarized the tool's request handling and finished. Priya has restarted since then and now has a follow-up question for it. She opens `/tasks` and selects "Earlier in this session", a row added in 2.1.319 that lists finished subagents. From there she reopens that subagent and messages it, which works after a restart and after the subagent has left the list.

Before closing the terminal, she checks `/usage`. For gateway developers without a spend limit, 2.1.319 added spend for today, this week and this month. She sees the three figures because her gateway runs 2.1.319 or later, which the feature requires.